**Claude's batch moderation JSON says `"id": 3`. How do I display the actual comment to my moderators?**

Use the `id` as a list index. When you moderate several messages in one Claude API call and tag each as `<message id={idx}>` using Python's `enumerate`, the `id` in the response corresponds to the message's position in the batch. With `user_comments` as the list you sent and `response_obj` as the parsed JSON reply:

```python
for violation in response_obj["violations"]:
    print(f"""Comment: {user_comments[violation["id"]]}
Violated Categories: {", ".join(violation["categories"])}
Explanation: {violation["explanation"]}
""")
```

Since `enumerate` starts counting at 0, an `id` of 3 points to the fourth comment. Index into the same list, in the same order, that you used to build the prompt, because the number refers only to a position in that batch.